**Checking which sections an agent wrote without printing everything**

To confirm that a Claude Managed Agents coordinator produced the expected sections in `proposal.md`, the headings are enough. With the Anthropic Python SDK (beta feature), where `client` is an `anthropic.Anthropic()` instance and `session` is the coordinator's session, find the `write` event and filter its content:

```python
BETAS = ["managed-agents-2026-04-01"]

proposal = ""
for ev in client.beta.sessions.events.list(session.id, limit=1000, betas=BETAS):
    if (
        ev.type == "agent.tool_use"
        and ev.name == "write"
        and ev.input["file_path"].endswith("proposal.md")
    ):
        proposal = ev.input["content"]
        break

for line in proposal.splitlines():
    if line.startswith("#"):
        print(line)
```

Markdown headings open with `#`, so the `line.startswith("#")` test keeps just the outline. The Claude Cookbook's multiagent sales-proposal recipe finishes with this check.